Not every model on the Claude Messages API accepts async tools. A developer who wants to keep an unsupported model has to rewrite the conversation so that every async call becomes an ordinary call with a single final result, and must drop the wait tool from `tools`. The alternative is to pick a supporting model. Sending the wait tool, a running result, or a late result to an unsupported model fails before Claude is called, with a 400 error that says `does not support async tools`.